Add Federation Rule Workspace and List Federation Rule Workspaces are the two Claude API endpoints at a federation rule's `/workspaces` path, where `{federation_rule_id}` identifies the rule.

```
POST /v1/organizations/federation_rules/{federation_rule_id}/workspaces
GET  /v1/organizations/federation_rules/{federation_rule_id}/workspaces
```

POST adds a workspace to the rule, and GET lists the rule's workspaces. Both require an OAuth access token with the `org:admin` scope, and Admin API keys are not accepted.